Mei does the technical setup for a small furniture brand. A colleague in sales wants to add a plugin to Claude for checking store figures, and Mei keeps a simple inventory of the tools that the team uses. For her notes she needs to know which component does the connecting and which address it talks to.

For the Windsor.ai for E-commerce plugin, the Claude marketplace listing answers both points under "What's included". The plugin contains a connector named Windsor Ecommerce, and that connector connects to `mcp.windsor.ai`. Mei can record the name and the host together. The plugin as a whole works through Windsor.ai to report on and update Shopify, Amazon Seller Central, WooCommerce, BigCommerce, Klaviyo and Google Merchant Center from Claude.